A freelance developer making a Windows kiosk for a hotel's conference rooms has sign-in working and wants to reach the audio controls. He is unsure how early he can ask for them. The Zoom plugin's Windows Meeting SDK authentication guide, in Anthropic's knowledge-work-plugins repository, answers with the steps that follow authentication. The app calls `CreateMeetingService`, then joins or starts the meeting, then waits for the `MEETING_STATUS_INMEETING` callback. Only at that point, the guide says, is it safe to use controllers such as `GetMeetingAudioController`. A successful authentication is therefore not enough, and neither is having called `Join()` or `Start()`. The kiosk code should hold its audio setup until `onMeetingStatusChanged` reports `MEETING_STATUS_INMEETING`, which is the status that marks the app as in the meeting.